Plugin hooks in Claude Code became fail-closed in version 2.1.299 (October 14, 2026). For any action that a plugin hook is able to block, Claude Code began refusing the action, instead of letting it through, whenever the hook cannot be handed the action or cannot hand back its answer. If the tool has already run by that point, its result is withheld.